Developers facing a codebase they don't know need to grasp its complex dependencies before they can contribute to it. Qodo, an Anthropic customer that deploys Claude across the development lifecycle, has a product for that situation. It explains those dependencies so that teams can navigate the unfamiliar code and make contributions right away, as Anthropic's customer story describes it. The product is called Qodo Aware.